**Odd one: our Claude API calls from Ruby normally retry, but file uploads stopped retrying after we switched to passing an `IO` descriptor. Is that a bug?**

It's intended. The Anthropic Ruby SDK accepts a raw `IO` descriptor as a file upload, but doing so disables retries. The library has no way to determine whether the descriptor points to a file or to a pipe, and a pipe can't be rewound for another attempt.

The SDK takes other forms of upload too: raw contents, a `StringIO`, an `Anthropic::FilePart`, or a `Pathname`. For a file on disk, `Pathname` also avoids paging a large file into memory:

```ruby
require "pathname"

anthropic = Anthropic::Client.new
file_metadata = anthropic.files.upload(file: Pathname("/path/to/file"))
```